`--trust-workspace false` on a Claude Code self-hosted runner gained a restriction in version 2.1.323 (November 12, 2026): the repository's settings could no longer disable your hooks or turn plugins on or off. The same restriction was applied to Claude Code sessions in VS Code when they run in an untrusted folder.